**One Agent Skill covers our finance, sales and product data. If a user asks about revenue, does Claude load all three topics?**

No, provided each topic has its own file. Consider this layout:

```text
bigquery-skill/
  SKILL.md          (overview, points to reference files)
  reference/
    finance.md      (revenue metrics)
    sales.md        (pipeline data)
    product.md      (usage analytics)
```

For a revenue question, Claude reads `SKILL.md`, finds the reference to `reference/finance.md`, and calls bash to read that file alone. `sales.md` and `product.md` stay on the filesystem and consume zero context tokens until they're needed. Loading only what each task requires is called progressive disclosure, and the filesystem-based model of Skills is what makes it possible.